# Code review: classifying Security posture controls in Python

This Python draft processes entries of the `controls` array that Anthropic's Compliance API returns from `GET /v1/compliance/organizations/{organization_id}/security_posture`.

```python
def in_effect(att):
    return att["state"] == "in_force"

def is_pass(control):
    return control["status"] in ("passed", "matches_profile")

def attestation_expired(control):
    return control["status"] == "review"
```

**`in_effect` misses a valid case.** A `state` of `null` also means that the attestation is in effect. It occurs only on manual controls. The other known states all mean not in effect: `review_due` (the end date has come), `setting_changed` (the check fails on a value other than the accepted one, or the accepted risk was already recorded as ended) and `check_passing` (the check passes, leaving no risk to accept). Unknown states count as not in effect.

**`is_pass` reads the wrong field.** The `status` explains a result and the `rating` is the result, with one rating per status. New statuses can be added, so count by `rating`, and treat an unknown rating as not Passed.

**`attestation_expired` confuses two unrelated values.** The status `review` marks an automatic control whose value is looser than recommended, and it is rated `failed`. It has no connection to the attestation state `review_due`.

```python
def in_effect(att):
    return att is not None and att["state"] in ("in_force", None)

def is_pass(control):
    return control["rating"] == "passed"

def review_due(control):
    att = control["attestation"]
    return att is not None and att["state"] == "review_due"

def failed_manual(control):
    return control["status"] == "failed" and control["current_value"] is None
```

The revised `review_due` will not catch every passed end date, because the response reports only the first applicable reason in the order `check_passing`, `setting_changed`, `review_due`. The added `failed_manual` helper exists because no field names a control's kind. For status `failed`, a `null` `current_value` identifies a manual control.